An MCP skill can tell Claude to run code, and its server can alter it at any moment, so only trusted servers should be added to Claude Code. Anthropic's scanning reaches two groups only: third-party Directory connectors added on claude.ai, and custom connectors while an Enterprise organization has scanning turned on. Everything else is outside the scan. A listing in the Directory does not change that when the server was added through the `claude mcp add` command.